**Worked example: turning cost per attempt into cost per pass for Claude Opus 5.5**

Cost per attempt counts failures and successes alike. Dividing it by the pass rate gives the cost per passed attempt, which shows what a working result costs.

The data comes from Anthropic's internal coding benchmark, run October 21 to 23, 2026. It had 134 repository tasks, graded by tests the agent cannot see, with five attempts per task in each of three runs. It ran on Claude Managed Agents multiagent orchestration (the `multiagent_20261001` type), with one predefined agent as the subagent and with inline agents and dynamic workflows off. Costs are list-price token costs with 5-minute prompt caching, and session runtime is excluded.

**Step 1.** Claude Opus 5.5 alone at `medium`, its default effort, passed 72.1% at $4.78 USD an attempt. Dividing $4.78 by 0.721 gives $6.63 USD per pass.

**Step 2.** Claude Opus 5.5 alone at `low` passed 63.0% at $1.84 USD. Dividing $1.84 by 0.630 gives $2.92 USD per pass.

**Step 3.** Claude Opus 5.5 at `medium` with Claude Haiku 5.5 subagents at `medium` passed 68.8% at $3.35 USD with no added prompt. With a 113-word delegation prompt as the orchestrator's system prompt, it passed 67.9% at $3.27 USD. Anthropic reports $4.86 and $4.81 USD per pass. Dividing the rounded figures can land a cent away from those values.

**Step 4.** Read the ranking with pass rate beside it. The `low` setting was the cheapest per pass, and it cost 62% less per attempt than `medium` (95% interval 59% to 64%). It also passed 9.1 percentage points fewer attempts (5.0 to 13.3), the lowest pass rate of the four configurations.